**I've been treating `frameDomains` as an allowlist that caps what my MCP App view can embed in Claude. Is that safe? If it's not a cap, why declare anything?**

Don't count on it as a cap. The list that Claude reports to the view, in `app.getHostCapabilities()?.sandbox?.csp?.frameDomains`, can contain origins that your connector's directory listing allows even though you never declared them for that view. Your declaration in `_meta.ui.csp.frameDomains` doesn't bound what the view is able to embed.

You should still declare each origin that you place in an `<iframe>`. Claude can restrict a view to its declared origins, and a site that you left out wouldn't be among them.